**Q: When should I skip Zoom's UI Toolkit and use the plain Video SDK?**

A: The Zoom plugin's `ui-toolkit/web` skill gives four cases where the raw Zoom Video SDK is the better choice than the Video SDK UI Toolkit, which is the prebuilt interface library. Use the raw SDK when you need complete custom UI control, when you are building a non-standard video experience, when you need access to raw video/audio data, or when you want to build your own rendering pipeline. An app that has to work on raw video data, for example, falls on the raw SDK side of that recommendation.